**Ending a member's sign-ins after a trade show**

Colette handles IT for a design firm. A salesperson demonstrated Claude on several borrowed booth computers and cannot remember which ones are still signed in. Colette wants her TypeScript admin tool to be able to end those sign-ins without visiting each machine.

Version 1.6.0 of the Anthropic TypeScript SDK, released on 2026-11-05, added support for signing organization members out everywhere. Colette upgrades her tool to 1.6.0 and uses that support to sign the salesperson out everywhere.

The upgrade brings two other additions that her tool's error handling can use. Release 1.6.0 added an error code for ramp limit errors, and it added error codes for External Key validation failures, so both kinds of failure can be identified by code.